# Questions and answers: workspaces and state in `anthropic_telemetry_destinations`

These answers concern the `anthropic_telemetry_destinations` data source of the Anthropic Terraform provider, which lists telemetry destinations.

**What does `workspace_ids` do?**
It limits the results to destinations that cover one or more of the listed workspaces. The IDs have the form `wrkspc_...`, the maximum is 100, and they are sent as `workspace_ids[]`.

**What happens with `workspace_ids = []`?**
Nothing is returned, because an empty list matches nothing.

**When does a destination count as covering a workspace?**
It does so when the workspace is on its `include` list, when the workspace is missing from its `exclude` list, or when its `workspaces.type` is `all`.

**Will a destination of type `all` match any ID at all?**
No. An ID that isn't the ID of one of the organization's workspaces matches no destination, whatever its type.

**Can a disabled destination appear in filtered results?**
Yes, destinations in either state can match. To tell them apart, read `items.state`, whose nested attributes are `enabled` and `disabled`.

**How can I see who disabled a destination?**
Read `disabled.reason`, which is read-only. It shows whether a caller or the API was responsible and, for the API, why. The nested attributes are `caller`, `invalid_address`, `redirect` and `sustained_failure`.

**Does `updated_at` reveal every change to workspace coverage?**
No. The field marks the last change to configuration or state. An update that changes the workspace list moves it, but adding or removing a single workspace on the list doesn't. Changes to `delivery_health` leave it alone too, while an update that sets a header value always moves it, even if the value is unchanged.